**My plugin folder symlinks to shared files elsewhere on disk. After uploading it to Claude Desktop (3P), those files are missing. Why?**

Claude Desktop 20.10192.0 or later on third-party (3P) leaves symbolic links out of the plugins and skills that users upload. A symbolic link is only a pointer to a file stored somewhere else, so when the link is dropped, the upload has nothing in its place. The upload has to contain the files themselves. Replace each link with a real copy of the file it points to, then upload the plugin again. The same rule applies when the thing you upload is a skill.